The merchant agent in the open-source Claude for commerce blueprint presents a daily digest of what needs attention, including low stock, slow movers, and order exceptions. It improves listing content and fixes catalog data using material the operator supplies. It recommends price changes and promotions within the store's guardrails and includes a margin preview. It also drafts marketing campaigns with audiences, placements, and budget.